**We handle `idp_hint=claude`, but no dialog appears**

*Our server now supports sign-up with Claude. I thought the Continue with Claude dialog would show up automatically for people adding our connector, but nobody sees it.*

It isn't automatic. The dialog box that offers **Continue with Claude** remains off for your connector listing until two things happen: you test it, and you ask Anthropic to turn it on. Deploying support for `idp_hint=claude`, the parameter that asks you to sign the person in with Claude and skip your login form, doesn't enable the dialog. Once it is on, the dialog appears when someone adds your connector from the Connectors Directory or a chat suggestion. Signing in with Claude is a beta, so its behavior can change.